**A 404 for a group that the organization does not have**

If a request to the Claude API's beta RBAC Groups endpoints refers to a group that is not among the organization's groups, the HTTP status is 404. A client can recognize this case by the error code, which appears at the error level and again inside `details`, an object of type `BetaRBACGroupNotFoundErrorDetails`. In both places the value is:

```
error_code: "rbac_group_not_found"
```